A workspace-bound `org:admin` token is not restricted to its own workspace on Anthropic's Admin API endpoints. The binding does matter for organization webhooks: a token bound to any workspace other than the Default Workspace can't use `/v1/organizations/webhooks`. Those endpoints can instead be called with an Admin API key (`sk-ant-admin...`), with a token bound to the Default Workspace, or with a token bound to no workspace.